# Questions and answers: testing a subagent tool in the single-agent-loop-kit

These answers describe step 4 of the skill in Anthropic's single-agent-loop-kit, where the main agent reaches a subagent through a wrapper tool.

**What does the tool require on the way in?**
Anything the subagent cannot work without, such as a serial number or an order id, is a required parameter passed through as given. Only the question is free text, because the main agent can omit a fact that sits in a free-text brief.

**What does it enforce on the way out?**
Code validates the subagent's reply against the response schema before the main agent receives it. All fields must be present with the right types and no extras. An empty reply is an error. A misshapen reply that says something is forwarded as low confidence, with a caveat that it was not checked. It is never presented as if it were an answer.

**How are those two guards tested?**
Directly, without a model in the loop. One test sends a call that lacks a required field and expects a refusal. The other supplies a result that does not fit the schema and expects it back flagged. Both remain as unit tests.

**Is a third test ever needed?**
Only if the wrapper took on a hard limit, for example a required approval or a cap on what the subagent may change. A direct call with a case that must be refused proves the rule and is kept too. Usually no rule moves, as the subagent retains its prompt and tools.

**How is the overall change scored?**
The eval runs as the next variant, and `change.md` goes in the variant directory with a first line stating what changed. The baseline for comparison is the last variant that was kept:

```bash
python3 <skill folder>/scripts/compare.py .claude/hillclimb/<flow> <last kept variant> <this variant>
```